**Support ticket walkthrough: tool calls stopped after a certificate reissue**

*Report (hypothetical).* "We reissued the server certificate for our MCP tunnel proxy from a new internal CA. The tunnel still connects, but requests no longer reach our MCP server."

*Context.* MCP tunnels on Claude Platform are in research preview. A request crosses three layers: cloudflared's outbound connection to the tunnel edge, inner TLS from Anthropic to the proxy, and routing with IP validation from the proxy to the upstream MCP server.

*Locating the layer.* Edge connection trouble is investigated in the cloudflared logs, and those showed no problem. The other two layers report through the proxy, which logs `tls handshake failed` for a rejected certificate and `IP validation failed` for an upstream address outside the allowed ranges. This proxy's log contained `tls handshake failed`, so Anthropic was refusing the proxy's certificate during inner TLS.

*Three checks on the certificate.*

| Check | Result in this ticket |
| --- | --- |
| Server certificate has not expired | Passed: it was newly issued and valid. |
| Subject Alternative Name matches `*.<tunnel-domain>` | Passed: the wildcard for the tunnel domain was present. |
| Signing CA is registered with Anthropic for this tunnel | Failed: only the previous CA was registered. |

*Resolution.* The team registered the new CA for the tunnel.

*For similar tickets.* Run all three checks, because a failure in any of them is consistent with the same log line, and a reissued certificate can have more than one fault. The tunnel's certificate requirements hold the complete validation rules, which are worth reading if the three checks pass and the handshake still fails.